Kwame, a tech lead, has eleven dependency-bot pull requests that have been sitting on github.com for weeks. This morning he set things up so that Claude would handle that bot's work, and he expected the backlog to start moving. It didn't.

PR Steward, a Claude Code feature, doesn't start by itself on a bot's pull request that was already open when the bot was listed in the `steward:` block of `.claude/skills/steward/SKILL.md` or when the repository was set to **On**. This applies when the pull request hasn't been pushed to, reopened, or marked ready for review since.

Kwame can get each old pull request going in either of two ways. He can have the bot push again so that the checks run again, or he can comment:

```
@claude steward
```